**Enabling Claude across a Slack workspace with Terraform**

To switch Claude on broadly in Slack, set the value at the workspace level, where it reaches each channel that has no value of its own:

```hcl
settings = {
  enabled = true
}
```

The workspace must already be set up in Claude Tag, for example because an organization owner connected it. Include any other stored setting worth keeping, since the first apply clears omitted ones. Claude Enterprise organizations place this argument in the beta Terraform resource `anthropic_beta_claude_tag_slack_workspace`.